A backend developer added a tidy-up step to the server between Claude Code and Amazon Bedrock. It tracks each content block in a streamed reply and discards any event that mentions a block already marked as finished, on the assumption that such events are glitches. His company also uses Bedrock guardrails, which can block a reply.

The tidy-up step conflicts with what Claude Code needs from an LLM gateway. When an Amazon Bedrock guardrail blocks a reply, the events that Bedrock sends can reference a content block whose `content_block_stop` event already arrived. Those events are part of what Bedrock sends in that case, and Claude Code relies on receiving them as sent.

He removes the filter, so the gateway passes Bedrock's stream events through without dropping or altering them, including the ones that arrive after a block's `content_block_stop`.